**Q: Before I add memory stores to our Claude Managed Agents project, what's their release status across clouds, and does zero data retention apply?**

Memory stores, which let an agent keep information across sessions, are in beta everywhere they are offered: the Claude API, Amazon Bedrock, Claude Platform on AWS, and Claude Models on Google Cloud (Anthropic managed).

They are not eligible for zero data retention (ZDR). Sessions are stateful resources, and their transcripts remain until you delete them. The single exception is self-hosted Managed Agents under Legacy ZDR.

If you self-host, note that sessions on self-hosted environments can't use memory stores on Claude Platform on AWS or on Claude Models on Google Cloud (Anthropic managed).